"Upgrade to Max" is the option that an existing free Claude user selects to subscribe to the paid Max plan for individuals. The user first logs in to their Claude account, then selects that option, chooses a usage tier of 5x or 20x, enters payment information, and confirms the subscription.